Between classroom observations, an instructional coach has roughly one planning period open this week. She is due to lead colleagues through a workshop on using AI and wonders whether any preparation fits into a gap that small.

The Claude Academy course "AI Fluency for pK-12 Train the Trainer" is short enough: it has 4 lessons and takes about 45 minutes. In that time it prepares pK–12 educators to lead AI fluency training for colleagues and provides a ready-to-run workshop kit grounded in the 4D Framework. She blocks 45 minutes on her calendar, opens the Claude for K-12 collection on Claude Academy, and picks the Train the Trainer course from the items under "Start here."